Fleet Management, Spotify's framework for changing many repositories at once, had a ceiling before Claude was added to it. Every transformation required engineers to write a deterministic script using abstract syntax tree (AST) manipulation or regex patterns. Because that work demanded specialized expertise, most automated changes stayed simple. Anthropic's case study notes that complex semantic migrations, the kind that require understanding context and making judgment calls, remained manual and labor-intensive.